A client that pages through members' spend limits needs two things from each 200 response: the rows and a cursor for continuing. The Claude API's beta List Effective Spend Limits method (`GET /v1/organizations/spend_limits/effective`, Claude Enterprise organizations only) supplies both at the top level of one JSON object. The spend summary rows sit in the array named `data`. The cursor, which is passed back through the `page` parameter and can be `null`, sits in `next_page`. Pagination goes by member, so one member's periods never split across pages.